A newsroom fact-sheet generator has accumulated model IDs from several teams, and its maintainer needs to know which can join a test of Claude's token spending. Effort sets how many tokens Claude spends on a response, and Anthropic lists 19 supported models for comparing effort levels. The Opus entries are `claude-opus-4-5-20251101`, `claude-opus-4-6`, `claude-opus-4-7`, `claude-opus-4-8`, `claude-opus-5`, `claude-opus-5-5` and `claude-opus-5-6`. Sonnet has `claude-sonnet-4-6`, `claude-sonnet-5`, `claude-sonnet-5-5` and `claude-sonnet-5-6`, and Haiku has `claude-haiku-5-5`. Fable covers `claude-fable-5`, `claude-fable-5-1` and `claude-fable-5-2`, while Mythos covers `claude-mythos-preview`, `claude-mythos-5`, `claude-mythos-5-1` and `claude-mythos-5-2`. A place on this list does not guarantee all five levels (`low`, `medium`, `high`, `xhigh`, `max`), because levels differ by model. The maintainer should remove any level that a model lacks and test each model separately, as calibration differs too.